The single agent loop kit's check-in after the baseline run also reports what the eval cannot see. It lists every uncovered chain, meaning a set of agents that run together in production, and every uncovered break, meaning an expected kind of failure such as a lost rule or an unwanted write. Each entry comes with the task Claude would add to cover it. The chains and breaks that the next change touches are placed first in the list.